### Field guide: what goes inside `user.custom_tool_result`

`custom_tool_use_id` and `content` carry the payload of a `user.custom_tool_result` event in Claude Managed Agents. The first holds the `id` of the `agent.custom_tool_use` event that is being answered, a value that looks like `sevt_abc123`. The second is a list of content blocks, so a single line of output is still wrapped in a list. In Python, with `event` as the `agent.custom_tool_use` event read from the session:

```python
{
    "type": "user.custom_tool_result",
    "custom_tool_use_id": event.id,
    "content": [{"type": "text", "text": "All 42 tests passed."}],
}
```